**Authorization server for the Salesforce MCP entry**

The authorization server setting (`authorizationServer` in managed configuration) of Claude Desktop's Salesforce MCP server entry accepts exactly one URL. The standard value, `["https://login.salesforce.com"]`, leads users to the shared Salesforce login page. An admin who prefers the org's own My Domain login page enters that URL in its place, as in this example:

```json
["https://yourorg.my.salesforce.com"]
```